**Self-grading instructions in a Claude design prompt**

A self-grading instruction tells Claude to check its designs against the standards stated in the prompt and to keep revising until they are met. The example prompt in Claude Academy's "Create brand assets" use case ends this way: "Evaluate and grade your work to make sure all these standards are met. If there is room for improvement in your designs, iterate until you've reached success."